`/claude-api prompt-audit` runs in a restricted form when `/claude-api latency-optimize` finds that the text of a Claude API prompt is itself the thing to change for speed. The audit's pattern tables and keep list act as the reference for judging instructions. The run is read-only and asks the developer nothing. Its billed checks are skipped, and neither the full report nor the diff is produced. Each finding enters the latency answer in brief: where it is, which pattern it matches, and the suggested action.